# Decision guide: restore, keep, or discard set-aside plugin secrets in Claude Code

When your organization replaces a plugin marketplace with another of the same name, Claude Code sets aside plugin options and secrets. The shell command `claude plugin restore-set-aside`, which requires Claude Code v2.1.321 or later, either brings them back or deletes them. You have three choices.

**Restore them** if you accept that any plugin installed under that `name@marketplace` id can read them. That includes a plugin that comes from the replacement marketplace.

```bash
claude plugin restore-set-aside formatter@my-marketplace
```

Consider existing values before you do this. If the id already has a value for some option, the restore can keep the current value and drop the set-aside one.

**Leave them set aside** if you don't want plugins under that id to read them and you don't want them deleted. This choice needs no command.

**Discard them** if you want them gone. The `--discard` flag deletes the set-aside options and secrets in place of restoring them:

```bash
claude plugin restore-set-aside formatter@my-marketplace --discard
```

## Finding the right id

Both commands above take the full `name@marketplace` id, so replace `formatter@my-marketplace` with your own. Run `claude plugin list` without `--json` and copy the id from the note it prints. A bare `name` such as `formatter` matches nothing. If you see `No options or secrets are set aside for <plugin>.`, confirm that you typed the full id before concluding that nothing was set aside.